**Which Claude tools must be declared before they can be added?**

Sending a full definition mid-conversation is a convenience that two tools lack. An agent that may need to operate a browser or a computer later has to list that tool in the request's `tools` array and surface it by name when the time comes. The restriction applies for the duration of the `inline-tools-2026-09-15` beta: a `tool_addition` block for computer use or browser use takes a `tool_reference`, and the inline form, `{"type": "tool_definition", "definition": {...}}`, isn't available for them.